A test suite for a school-timetabling assistant treats every null from the Claude API's cache diagnostics as a pass. That helper merges two different answers, and neither one proves that the prompt cache worked.

Cache diagnostics, which is opt-in and not on every platform, compares a request with its predecessor on the server. Its two null-looking results mean this:

| Result | Meaning |
|---|---|
| `diagnostics: null` | Nothing diverged before the last breakpoint. This is not proof of a cache hit. |
| `{"cache_miss_reason": null}` | The comparison wasn't ready. Check the next turn. |

A breakpoint is a position marked with `cache_control`. To confirm a hit, the test should look at `usage` and assert `cache_read_input_tokens > 0` on a second identical request. When it sees `{"cache_miss_reason": null}`, it should treat the result as pending and read the following turn.